**Picking both the model and the level for one run**

An application may want a particular Claude Managed Agents session to use its own model settings at a known effort level. Both choices travel in the same object, passed as the session's `model` override, and they must be compatible: asking for a level that the model does not support yields a 400 error. The level can be a string or an object, as here:

```json
{"id": "claude-opus-5-6", "effort": {"type": "high"}}
```

The key to include in the override is `effort`.